**What goes away when I delete a chat?**

*"Cleaning up my sidebar in unified Claude. Will deleting chats wipe my Cowork stuff?"*

Some of it, depending on how the work started. In the unified Claude experience on Team plans, deleting a chat also deletes the cloud sessions Claude started in that chat, including their transcripts.

These aren't deleted with a chat:

- Cowork cloud sessions you started directly
- scheduled tasks and their runs
- Cowork history on your computer

Watch for one exception: if you continued a Cowork task in a chat, deleting that chat can also delete the task. Check for continued tasks you still want before you remove their chats.